**Q: We priced out our production traffic, so the homework for picking a Claude model is done, isn't it?**

Only part of it. Three questions should have answers before you choose a Claude model, and your estimate covers half of one.

1. **Capabilities:** Which features and capabilities does your application need?
2. **Speed:** How quickly does the model need to respond in your application?
3. **Cost:** What is your budget, counting both development and production usage?

Add development usage to your cost figure, then answer the other two questions. The answers steer where you start. Tight latency and cost sensitivity point toward Claude Haiku 5.5, while complex reasoning or accuracy that outweighs cost points toward Claude Opus 5.6.